**Managed MCP server in Claude Desktop on 3P**

A managed MCP server is the means by which an administrator of Claude Desktop on third-party (3P) gives users a connector. Three tasks are involved: adding the managed MCP server, setting up its sign-in, and allowing MCP Apps. The word "managed" marks a server that the organization supplies, as opposed to one that a user adds, and such servers take precedence over the organization's plugins and over anything users add.